A volunteer-run food bank wants a go-live checklist for its donor thank-you letter writer, which is moving from Claude Models on Google Cloud (Anthropic managed) to Claude Models on Google Cloud (Google managed). The steps run in this order:

1. Confirm that the project and the identity making the calls meet the access requirements, such as an IAM role with the `aiplatform.endpoints.predict` permission.
2. Install the SDK package for the Google managed client.
3. Replace the import and the client.
4. Check model IDs, and verify that none of the features the code uses appears on the unsupported list, which includes the Files API and Message Batches API.
5. Send a test request to confirm the setup, then run the letter writer itself.

Before production traffic moves, read about the rate limits, which Google Cloud manages for this offering.